**Q: We'd like to log why Managed Agents workflow runs fail. Could the error text echo documents the run was reading?**

**A:** It won't. In Claude Managed Agents (beta), the `message` on a failed run is a short sentence written by the server. It contains no content from the run, so it is safe to log.

Look for it inside `result` on the `workflow_run.status_ended` event, which has no top-level `error` field. Only a result whose `type` is `"error"` carries `result.error`, with a `type` and a `message`. Results of type `completed` or `stopped` have no error, so check the type first. In Python, with the event as a dict:

```python
result = event["result"]
if result["type"] == "error":
    err = result["error"]
    print(event["workflow_run_id"], err["type"], err["message"])
```